Placing an AGPL component behind an API in a microservices architecture does not stop it from triggering, because AGPL's network-interaction clause makes serving the software over a network count as distribution. Most other licenses are not triggered by a network API call. Under MPL the copyleft attaches to modified files alone and leaves the rest of the work untouched, so the question is whether anyone modified a copyleft file. These readings are those of `oss-review`, the open source license skill within the ip-legal plugin of Anthropic's claude-for-legal repository.